# How to start immersive mode with the Zoom Apps SDK

Immersive mode is the state in which an app uses the Zoom Layers API to draw its own video layout in a meeting. These steps follow the quick start in the Immersive Experiences guide of the Zoom plugin for Claude, part of Anthropic's knowledge-work-plugins repository.

**1. Know which plugin skills apply.** The guide treats `zoom-apps-sdk` (Layers API) as the primary skill and `oauth` as the skill for authentication and authorization. `zoom-rest-api` is optional and serves meeting management.

**2. Import and configure the SDK.** Import `zoomSdk` from `@zoom/appssdk`, then call `zoomSdk.config()` with `version: '0.16'` and eight capabilities.

```javascript
import zoomSdk from '@zoom/appssdk';

await zoomSdk.config({
  capabilities: [
    'runRenderingContext', 'closeRenderingContext',
    'drawParticipant', 'clearParticipant',
    'drawImage', 'clearImage',
    'getMeetingParticipants', 'onParticipantChange'
  ],
  version: '0.16'
});
```

**3. Start immersive mode.** Call `runRenderingContext` with the view set to `'immersive'`.

```javascript
await zoomSdk.runRenderingContext({ view: 'immersive' });
```

**4. Get the attendees.** The call to `getMeetingParticipants` returns an object from which the quick start takes `participants`.

```javascript
const { participants } = await zoomSdk.getMeetingParticipants();
```

**5. Lay them out.** Position the participants with `drawParticipant()`. The quick start marks this step with a comment and does not spell out the call's arguments.

**6. Look at a fuller implementation.** Zoom's sample app for custom layouts, which the guide links, is at https://github.com/zoom/zoomapps-customlayout-js.